**The subject check in Claude Tag authorization server connections**

The subject check is the test your authorization server runs on every identity token from Claude Tag to confirm that it belongs to your organization. At minimum, reject any token whose `sub` doesn't begin with your **Subject prefix**, `wimse://identity.anthropic.com/org/<your organization ID>/agent/`. An equivalent method is to pin `iss` and reject any token whose `tenant` isn't your organization ID. The check is required because all organizations' tokens share one issuer. Nothing tests it for you: the connection check, the console's probe for gateways, doesn't run for token endpoints.